**Multi-agent planning for a session of big tasks**

Nadia leads a backend team and has set aside an afternoon for several large migration tasks in VS Code. She would like Claude to plan multi-agent work for each one, without her asking for it every time.

The **Ultracode** switch in the Claude Code VS Code extension does this. With the switch on, Claude plans a multi-agent workflow for each substantive task in the current session.

To turn it on, Nadia opens the model picker by clicking the current model's name at the bottom of the prompt box, or by typing `/model` there, and then flips **Ultracode** on. Two conditions apply: the picker shows the switch only when the selected model supports it, and Ultracode requires dynamic workflows. If she doesn't see the switch, model support is the thing to check.